**Q: Hi all, first week with this stuff. Claude gave me numbers for where a logo is in my photo. Relative to what, exactly? Which corner, and which image?**

They are pixel positions counted from the top-left corner of the image Claude actually processes, meaning your photo after any resize. That holds for bounding boxes, click points and UI element positions returned through the Claude API.

If the photo was within the model's limits, nothing was resized and the numbers apply to your file directly. If it was larger, Claude downscaled it first, and the numbers describe the smaller copy, so they need converting back before you draw on the original. The limits are 2576 px on the long edge and 4784 visual tokens for Claude 4.7 and later models, and 1568 px and 1568 tokens for all others.